**Keeping Claude Desktop on Bedrock, Agent Platform, Foundry, or a gateway after restricting sign-in**

Teams that run Claude Desktop through Amazon Bedrock, Google Cloud's Agent Platform, Microsoft Foundry, or an LLM gateway need the provider configuration delivered by IT once sign-in is restricted to a claude.ai organization. Provider settings that individuals entered in the app themselves are disregarded starting with the first launch after the restriction arrives. The remedy is to ship the configuration inside the Claude Desktop policy that carries the restriction, which is the `forceLoginOrgUUID` key.